A research analyst who already relies on several data and investment firms wonders whether those firms ship their own add-ons for Claude, separate from Anthropic's bundle for advisors.

Some do. The README of Anthropic's Claude for Financial Advisors plugin said that some partners also offer their own plugins. At the time it was written, BlackRock was launching one for Advisor Center, joining existing plugins from S&P Global and LSEG. Two of the three were described as already existing, while BlackRock's was described as launching.

The analyst should keep BlackRock's plugin distinct from the BlackRock connector listed for Claude for Financial Advisors. That connector brings Advisor Center's portfolio analytics, model portfolios and investment research resources to advisors through Claude, while the Advisor Center plugin is BlackRock's own offering.